Targeted wins that build confidence, rather than an attempt at overnight transformation, mark the financial services teams getting real results from AI agents, in Anthropic's account. The advice that follows has three steps: choose a single specific pain point, demonstrate the value there, and only afterward widen the effort. Anthropic calls starting small the key, and gives this guidance at the close of Chapter 02 of its financial services guide to building autonomous AI agents.